**Asking Claude about the code in a repository**

A question such as "Where is the retry logic, and what happens when it gives up?" depends on Claude being able to read your source files. In the Claude apps, the feature that supplies them is the GitHub integration. From an added repository it pulls in branch content, the names of files, and the contents of those files. Those three items are the complete list, so questions should rest on the code itself and not on commits, issues, pull requests, or metadata.